**Code review flagged a missing `async_tools` on my new deployment. Fair?**

*The reviewer didn't say why, and my scheduled Claude Managed Agents job seemed complete with agent, environment, events and schedule.*

The comment is fair: set it on new deployments. In Managed Agents (beta, `managed-agents-2026-04-01`), adding the field gives async tools to the session that each scheduled run creates. In the JSON body:

```json
"async_tools": {"type": "enabled"}
```

With the Python SDK, pass `async_tools={"type": "enabled"}` to `client.beta.deployments.create(...)`. One consequence matters before you merge: async tools change how a client answers calls, so review any client code of yours that answers calls for those sessions.